A call that was waiting for a developer's answer can be closed unanswered at the session budget cap in Claude Managed Agents (beta, sessions with async tools). This occurs when the script behind it is ended because of what else runs on the thread. The trigger is a thread whose only running calls are long MCP calls of the kind that can outlast the usual MCP tool time limit, called MCP Tasks; the server cancels them, ends their scripts and closes those scripts' open calls.